GitHub routines in Claude Code are automations that start on GitHub repository events, and Anthropic reported two patterns for them among early users on April 14, 2026. Library port: every PR merged to a Python SDK triggers a routine that ports the change to the parallel Go SDK and opens a matching PR. Bespoke code review: when a PR is opened, the routine runs the team's own checklist across security and performance and leaves inline comments before a human reviewer looks.